Consider a pipeline that first reads which GitHub repositories a Claude Tag Bundle grants and then sends an updated list. It performs both kinds of call, so its credential needs both scopes: `read:claude_tag` for the read and `write:claude_tag` for the change. The credential is an Enterprise Admin API key, kept in the `ANTHROPIC_API_KEY` variable. The general Claude Tag API prerequisites must also be met, and the API is in beta for Claude Enterprise organizations only.